Replit, the agentic software creation platform built on Claude, grew its annual recurring revenue from $1M to $240M, according to Anthropic's customer case study on the company. The case study lists this growth among the results Replit achieved with Claude and ties it to the scaling of Replit's AI-native platform, where people without coding skills build applications in natural language.